A botanist loves old field notebooks, with their crowded marks and tiny labels. She would like an abstract print about homesickness that has the same studied look, and she asks how such an effect is built.

Anthropic's canvas-design skill, in the anthropics/skills repository, describes a method. It tells Claude to treat the abstract design as if it were a scientific bible and to borrow the visual language of systematic observation. That means dense accumulation of marks, repeated elements or layered patterns, which build meaning through patient repetition and reward sustained viewing.

On top of this, Claude is to add sparse, clinical typography and systematic reference markers. Their purpose is to suggest that the piece "could be a diagram from an imaginary discipline," treating an invisible subject with the reverence usually reserved for documenting observable phenomena.